**No agenda was posted for this month's MCP Governance Working Group meeting, so I figure it's off. Correct?**

It's still on. The monthly working session of the Model Context Protocol (MCP) Governance Working Group is a standing slot, and a missing agenda is not grounds for cancelling it. Leads publish an agenda in `#governance-wg` only when items are known, so its absence doesn't signal a cancellation. There is a rule for prolonged inactivity, though. If three sessions in a row draw neither attendance nor agenda items, the Leads go to the Core Maintainers and propose either a reduced meeting cadence or retirement.